**Q: How does the computer use toolset know my display resolution? And can I stop Claude from using certain actions?**

You don't declare a resolution. On the Claude API, the computer use toolset entry takes no display dimensions, and it takes no `name` either. The type alone is enough:

```json
{
  "tools": [{ "type": "computer_toolset_20260801" }]
}
```

Coordinates are expressed in the pixel space of the screenshots that your application returns. A position in one of Claude's mouse actions therefore refers to pixels in those images.

For the second part, yes. The toolset entry has a `configs` field, and you can turn individual actions off through it.